An app that creates or updates Zoom meetings asks for `meeting:write`, and one that only reads meeting data asks for `meeting:read`. Accessing recordings calls for `recording:read`, while managing them calls for `recording:write`. Reading a user profile maps to `user:read` and updating it to `user:write`. For Zoom Phone, `phone:read` reads its data and `phone:write` manages it. These eight OAuth permissions make up the "Common Scopes" table in the authentication guide of the Zoom plugin, found in Anthropic's knowledge-work-plugins repository.